Someone who wants to link Claude with a team's existing tools or data sources will find two kinds of connector described in the Claude Help Center: pre-built ones and custom ones. Questions about the first kind belong to the group of articles titled Pre-Built Connectors, while the second kind has its own group, Custom Connectors. For guidance on the feature at large, a third group is titled General. All three sit inside the Help Center collection called Connectors.